**Q: A life sciences AI center of excellence is basically a team of data scientists, isn't it?**

Data scientists are only one of three groups. Anthropic's Enterprise AI Transformation Guide for Life Sciences says that a center of excellence, a specialized team dedicated to sustaining and expanding AI capability, should include technical architects who understand integration and data flows. It should also have domain experts from each major function, who translate scientific needs into AI opportunities. The data scientists complete the team, and the guide describes their role as tuning performance and spotting emerging capabilities.